**Every request writes to the cache and none reads from it**

When Claude API usage shows cache writes on every call and zero cache reads, check whether a changing value such as a timestamp sits at the top of the cached system prompt. Moving that value into the user message gives the model the same information while the system prompt's bytes stay identical between calls. In Anthropic's Python SDK:

```python
client.messages.create(
    model=MODEL,
    max_tokens=512,
    system=[{"type": "text", "text": STABLE_PREFIX, "cache_control": {"type": "ephemeral"}}],
    messages=[{"role": "user", "content": f"[session_started={datetime.now().isoformat()}]\n{question}"}],
)
```

Here `STABLE_PREFIX` holds the unchanging instructions and `question` the user's text. Keeping the prefix byte-stable this way is what lets prompt caching produce hits.